**Worked example: from a control change to a new prompt**

A playground built by the `playground` skill (from the playground plugin in Anthropic's claude-plugins-official repository) is an HTML page with controls, a live preview and a generated prompt. The skill keeps all configurable values in one `state` object, which every control writes to and every render reads from:

```javascript
const state = { /* all configurable values */ };

function updateAll() {
  renderPreview(); // update the visual
  updatePrompt();  // rebuild the prompt text
}
// Every control calls updateAll() on change
```

The preview must update instantly on every control change, and there is no "Apply" button. The prompt text is rebuilt in the same call:

```javascript
function updatePrompt() {
  const parts = [];

  // Only mention non-default values
  if (state.borderRadius !== DEFAULTS.borderRadius) {
    parts.push(`border-radius of ${state.borderRadius}px`);
  }

  // Use qualitative language alongside numbers
  if (state.shadowBlur > 16) parts.push('a pronounced shadow');
  else if (state.shadowBlur > 0) parts.push('a subtle shadow');

  prompt.textContent = `Update the card to use ${parts.join(', ')}.`;
}
```

Suppose a user leaves the border radius at its default and sets the shadow blur above 16. The first check adds nothing to `parts`, the second adds 'a pronounced shadow', and the prompt reads "Update the card to use a pronounced shadow." A blur above 0 but no higher than 16 would produce "a subtle shadow" instead.

This output reflects the skill's rules for prompts. A prompt is a natural-language instruction rather than a value dump, it mentions only non-default choices, it updates live, and it includes enough context to act on without seeing the playground. A copy button places it on the clipboard and briefly shows "Copied!".